An animation studio's render assistant includes a hand-written "pause" tool, complete with a description and an input schema, so that Claude has something to call while frames are being produced.

Async tools on the Claude Messages API define a tool for this purpose. Its type is `wait_20261101`, its name is `wait`, and its whole entry in `tools` is:

```json
{ "type": "wait_20261101", "name": "wait" }
```

The entry has no `description` and no `input_schema`. After the application answers the render call with a `tool_result` whose `status` is `"running"`, Claude calls `wait` when it has nothing else to do or say until a result arrives. The application answers that call, so the waiting happens on its side.

Claude Opus 4.8 and newer models accept the wait tool, and older ones return a 400 error. The studio needs its own tool loop, because the SDK's tool runner replies with an error such as `Error: Tool 'wait' not found`.